Luis trimmed the launch list for his recipe-sharing app, and everything he cut went into one long "later" pile. It mixes things planned for next month with distant dreams, and his engineer asks which of them should affect today's database design.

The write-spec skill in Anthropic's product-management plugin treats the two lower requirement tiers differently. P1 requirements, the Nice-to-Have tier, should be things the team is confident it will build soon, not a wish list. P2 requirements, called Future Considerations, are "architectural insurance": they guide design decisions even though the team is not building them now.

So Luis can split the pile. Photo uploads, which the team firmly expects to build shortly after launch, fit P1. Shared family cookbooks are out of scope for v1, but recording them as P2 tells the engineer to design in a way that supports them later.